**Why the one-tap approval is missing for an MCP tool**

In Remote Control, or in an application built on the Agent SDK, tool calls can usually be approved with a single tap. For certain Model Context Protocol (MCP) tools that shortcut is absent, and the full permission prompt appears in its place. Claude Code does this so that a person answers the prompt instead of tapping through. It happens when the server's `tools/list` entry for the tool has `_meta["anthropic/requiresUserInteraction"]` set to `true`.